**Q: When was the MCP Server Card Working Group's charter first put in place?**

The initial charter was recorded on 2026-03-26, which is March 26, 2026. That date appears in the charter's changelog with the description "Initial charter". The charter sets out the mission, scope, leadership, decision rights, meetings and success criteria of the MCP Server Card Working Group. This is the Model Context Protocol group responsible for defining what a Server Card is, the standardized document format it must follow, and how clients discover the card for a given server.